# Frequently asked questions: starting a Claude Managed Agents session and collecting its results

Claude Managed Agents is a hosted agent service. Anthropic runs the agent loop, and the agent's tools execute in a per-session sandbox (or on your own worker in a `self_hosted` environment). Each run is called a session. These answers apply whichever SDK language the client uses.

**I mounted a repository incorrectly. When do I find out?**
At session creation. `sessions.create()` resolves the resources attached to the session, so a faulty mount produces its error during that call, while token spend is still zero.

**Does a successful `sessions.create()` mean a container is running?**
No. Creating the session resolves its resources, but that step does not itself provision the sandbox.

**The session exists. Do I send the task or start listening first?**
Listen first. Open the event stream, and only then send the kickoff, which is the event that gives the agent its work. The kickoff is either `user.define_outcome` with a rubric or `user.message`, never both.

**Which event tells me how much the session has used?**
Usage arrives on `span.model_request_end`. A client that logs or totals consumption should read it from that event as the stream delivers it.

**Where do the agent's finished files go?**
Artifacts land in `/mnt/session/outputs/`. To enumerate them from the client, list files with the session's ID as the scope:

```
files.list({scope_id: session.id, ...})
```

The `...` stands for any remaining arguments, and `session` is the session that you created.

**What is the overall order, then?**
Create the session and deal with any resource error, open the stream, send the kickoff, record usage while events flow, and list the outputs by `scope_id`.